`client.beta.messages.count_tokens` takes `model`, `messages`, `betas` and `context_management`, and it previews how many tokens a prompt will use once context editing has been applied. This Anthropic Python SDK method calls the Claude API token counting endpoint. Context editing, which clears old tool results or thinking blocks on the server, is in beta, so the call includes the `context-management-2025-06-27` header.

```python
response = client.beta.messages.count_tokens(
    model="claude-opus-5-6",
    messages=[{"role": "user", "content": "Continue our conversation..."}],
    betas=["context-management-2025-06-27"],
    context_management={"edits": [{"type": "clear_tool_uses_20250919"}]},
)
```